Setting up a new laptop, a data analyst wants to sign in to Claude Code from the terminal. He guesses the obvious command, `claude login`, and gets a message pointing somewhere else rather than a working session.

That is intended. Claude Code 2.1.345 (December 10, 2026) changed `claude login` and `claude logout` to point the user to `claude auth login` and `claude auth logout`, instead of starting a session. The commands to use for signing in and out are the ones under `auth`:

```bash
claude auth login
claude auth logout
```

The analyst runs the first to sign in, and the second when he wants to sign out. If his setup notes list the short forms, he should replace them, because on 2.1.345 and later the short forms direct him to these two commands.